**"One report, one purpose"**

"One report, one purpose" is a rule of the report-builder skill in Anthropic's Small Business plugin. It governs how much belongs in a single report spec, the saved definition of a report. If an owner describes eight unrelated metrics, the rule holds that this is probably two reports. The skill tells Claude to suggest the split rather than build one unreadable pack.